**How to give Claude a legal team's context and style, following Mark Pike's example**

Mark Pike is Associate General Counsel and a product lawyer at Anthropic. Anthropic's December 8, 2025 article on its legal team draws practical guidance from his experience for lawyers who are adopting AI. The steps below follow part of that guidance.

1. **Connect the knowledge sources.** MCP, the Model Context Protocol, lets information held in other systems be pulled into Claude. According to the article, the benefit is that the right context surfaces at the right time. At the time of publication, Anthropic's legal team used MCP to connect Claude to Slack messages, Google Calendar, JIRA tickets and Google Drive.

2. **Capture a writing style in a Skill.** Skills are files of instructions, scripts and resources that Claude loads when a task calls for them. Pike used them for workflow consistency and also for voice. For the latter, he had Claude study ten recent memos of his, so that it could learn his formatting preferences and the usual contents of his product legal briefs.

3. **Keep a lawyer in charge.** The article warns that AI can still hallucinate and says to always verify citations and outputs. It recommends AI for the first pass, triage and drafting, not for final judgment. Pike's workflows route to lawyers for approval.

Pike described the purpose of his team's use of Claude in these words: "We're not replacing lawyers. We're pushing out the frontier of what's possible. We're empowering them with the skills and tools they need to get their best work done."